**An issue tracker ships a new tool mid-chat**

A user is several turns into a Messages API conversation that uses an issue tracker's remote Model Context Protocol server through the beta MCP connector. The server's operators add a tool, as they may do at any time. If nothing fixed the tool list, the user's next message can come back as a 400 error from the prefix check on thinking blocks. To keep such a change from altering what Claude sees partway through, use a pinned tool list, available in beta with either `mcp-client-2026-11-21` or `mcp-client-2026-09-15`.